The Rome2Rio plugin for Claude accepts questions about any trip, according to its listing in the Claude marketplace. That range runs from local routes to global journeys. The listing says users instantly see ways to get there by train, bus, ferry, car or flight, and also by combinations of those modes, all gathered in one place. A map is included, which the listing says makes it easy to view and compare the travel options.